Rafael manages releases for a web team whose habit is that two people look at every change before it merges. Nothing in GitHub enforces this. He has read that the team's new pull request agent doesn't merge things and figures the habit is enough.

He has part of the picture. PR Steward, the agent that works on open GitHub pull requests, is designed not to approve or merge them. In an Anthropic-hosted environment, though, Anthropic's service does not refuse a merge request from a PR Steward session acting as its GitHub App. Merging is among the requests that the service allows and leaves to GitHub's branch rules, and those rules control only the branches that have them.

Rafael's next step is to turn the habit into a setting: use branch protection to require the approvals he wants before anything merges.